`descriptive` and `not_attested` are values that `rating` can take in Security posture results from Claude Platform's Compliance API, so `passed` is not the only outcome to expect. An example response shows one control of each kind. `allowed_invite_domains` has `descriptive` as both status and rating, with `desired_state` set to `null`. `oauth_conditional_access` has `not_attested` as both status and rating, and its `setting_name` and `current_value` are each `null`.